Kenji supervises a finance operations team and needs to see, person by person, who has spare hours and who is past their limit, plus one set of totals for his VP.

Two parts of the output template in the capacity-plan skill of Anthropic's Operations plugin serve him. The Current Utilization table has a row per person or role, with hours per week and a utilization percentage:

```markdown
| Person/Role | Capacity | Allocated | Available | Utilization |
|---|---|---|---|---|
| [Name/Role] | [hrs/wk] | [hrs/wk] | [hrs/wk] | [X]% |
```

The Capacity Summary then rolls this up into total capacity, currently allocated hours and available hours per week, with percentages for the latter two. It also counts the people who are overallocated, meaning above 100%. Kenji gets both sections by running `/capacity-plan` for his team.